Priyanka runs infrastructure for a robotics firm whose GitLab server sits on an internal network with no public address. Her team wants Claude to answer questions about merge requests from their channels, and she wonders whether adding a token will be enough.

It won't be, given where that server lives. The Claude Tag GitLab connector lets Claude read repository contents, manage issues, review merge requests and check pipelines through the GitLab API, and it does support self-managed GitLab instances, meaning ones that a company hosts itself. The condition is that the instance must be reachable from the public internet. In an Anthropic-hosted environment, an instance on a private network without a public address can't be connected. Priyanka should settle the question of public reachability before she creates an account and token for Claude.